Deactivating a member's Slack account deletes none of the data Claude Tag stores on Anthropic's side, though Claude no longer responds to that member. Their account link (the link between their Slack and Claude accounts), their direct-message conversations and notes, and their messages in channel transcripts all stay. Channel routines they created keep running. Routines they set up in one-to-one direct messages keep running until they're removed from the Claude organization.